A Ruby developer maintains an event-ticketing site whose outbound traffic goes through a proxy. A colleague on a Python service passed `http_client` when creating an Anthropic client, so the Ruby developer searches for a matching way to swap in a custom HTTP client and finds none.

The Anthropic Ruby SDK is the exception here. Replacing the HTTP client at client creation works through `http_client` in Python, `fetch` in TypeScript, `HttpClient` in C#, `option.WithHTTPClient()` in Go, `ClientOptions.builder().httpClient()` in Java, and a `transporter` request option in PHP. Ruby offers a `proxy` option on `Anthropic::Client.new`, which is the setting the ticketing site needs.

If the developer also wants to run code around each request, such as logging, Ruby supports SDK middleware. It is registered with `middleware: [first, second]` at client creation, and each middleware forwards the request with `call_next.call(request)`.